Tomás had Claude build his pipeline deck from Salesforce reports on Monday, and two deals moved before Wednesday's review. He wants a quick routine for deciding whether the slides still hold.

Check a CRM-based deck from Claude in a fixed order. Start with the pull date in each footer, which Claude includes when the request asks for it. Pipeline numbers shift daily, so if deals have changed since that date, ask Claude to pull the report again. Next, hold the totals, stages and risk flags up against the CRM and against your own read of each deal. Last, before any part of it goes to a customer, read it for internal numbers such as pipeline coverage or deal size, and take out any that appear. For Tomás, the first step alone means asking for a fresh pull.